A page of Claude cost data can hold more rows than you asked for. This happens on `/v1/organizations/analytics/cost`, in the beta Usage and Cost Analytics API, when results are split by `token_type` or `cost_type`: the rows created by that split fall outside the count. Every other row is counted, on `/cost` and on `/usage` alike, by a setting that defaults to 20 and goes no higher than 1,000. That setting is `limit`.